# How plugin updates reach Claude Code users

A plugin marketplace is a `marketplace.json` catalog that Claude Code users add and install plugins from. After its owner pushes a change, the change reaches a user by one of two routes.

The first route is background auto-update, the unattended refresh of marketplaces and installed plugins that Claude Code performs after a session starts. For a marketplace you host, it starts out off. You can't enable it from the catalog, because `marketplace.json` has no field for it. Someone on the receiving side has to turn it on:

- **A user** opens `/plugin`, goes to **Marketplaces**, selects the marketplace, and turns on auto-update.
- **An admin** sets `"autoUpdate": true` on the marketplace's `extraKnownMarketplaces` entry in managed settings. Auto-update is then on for everyone who receives those settings.

The second route is a manual update, which is how users get changes while auto-update is off. Inside a session the command takes the marketplace name:

```
/plugin marketplace update <name>
```

From the shell, the command names both the plugin and the marketplace:

```bash
claude plugin update <plugin>@<name>
```

Both routes share one rule: a user gets a new copy of a plugin only when its computed version changes. Claude Code takes that version from `plugin.json` first and from the marketplace entry second. An owner who sets `"version": "1.0.0"` and pushes commits without changing the string delivers nothing, whether users update by hand or have auto-update on. A plugin loaded in place from a marketplace added from a local path is an exception, since it loads the current files at every session start whatever its version string says.